**Where a deposition outline's inputs come from**

Background, key documents, theory-linked topics and impeachment material make up the deposition outline, and they draw on two inputs. One is the set of documents written by or mentioning the witness, pulled from the eDiscovery platform. The other is the case theory and key facts, read from `~/.claude/plugins/config/claude-for-legal/litigation-legal/CLAUDE.md`. Loading that file, retrieving those documents and assembling the outline are the steps that the deposition-prep skill of Anthropic's litigation-legal plugin, in the anthropics/claude-for-legal repository, assigns to Claude.